**How to approve subagent tool calls with the Python SDK in Claude Managed Agents (beta)**

This procedure applies to multiagent sessions in Claude Managed Agents, where subagents run in their own session threads and your client reads the primary thread (the session-level event stream).

1. **Know which calls will ask.** Your permission is needed in two cases: the tool is under the `always_ask` policy, or it is under `auto` and the server reaches no determination.

2. **Check whether the short loop fits your session.** The snippet below belongs inside the event loop of your tool confirmation handler, where `stop` holds the idle event's `stop_reason`. It allows every call listed in `event_ids`. Use it only if the session has no custom tools and doesn't run in a self-hosted sandbox.

```python
for event_id in stop.event_ids:
    client.beta.sessions.events.send(
        session.id,
        events=[
            {
                "type": "user.tool_confirmation",
                "tool_use_id": event_id,
                "result": "allow",
            }
        ],
    )
```

3. **Account for event order.** The loop trusts the list in the idle event, and that list can run ahead of the stream. A subagent's `session.thread_status_idle` may reach the primary stream earlier than the `agent.tool_use`, `agent.mcp_tool_use` or `agent.custom_tool_use` events that it names. Sending `user.tool_confirmation` for a call whose event is still on its way can return a 400 error.

4. **Trigger on the call itself to avoid the error.** Have the handler look at each tool call's own event when it arrives on the primary stream and read its `evaluated_permission` value. When that value is `ask`, send the confirmation at that point. The call's event has then already arrived, so the confirmation isn't early.